**Q: We never set `sshClientPath` on our Macs, so why does Claude Desktop say "Ask your IT team to fix the configured SSH program"? I assumed that card only appears when a custom path is wrong.**

A wrong custom path is only one cause. On macOS or Linux, Claude Desktop also shows this card in an SSH remote session when three conditions hold together:

* `sshClientPath` isn't set.
* `sshTransport`, the setting that chooses between the app's built-in SSH client and the device's OpenSSH client, is `system-openssh`.
* The device can't start its own `ssh`.

In that case the program at fault is the device's own `ssh`, not one that you named. Select **View details** on the card to see the program's path, and work out why the device can't start it.